**`multiagent.multiagent_20261001.workflows.enabled.predefined_agents.agent`**

This block belongs to the `anthropic_beta_agent` resource of the Anthropic Terraform provider, which defines a Claude Managed Agents agent. It describes one entry in the list of predefined agents that a run's plan can use. The block has two optional attributes. `id` is a String holding the agent ID. `version` is a Number naming the specific agent version to use, and it must be at least 1 if specified.

```terraform
multiagent = {
  multiagent_20261001 = {
    workflows = {
      enabled = {
        predefined_agents = [{
          agent = {
            id      = anthropic_beta_agent.example_beta_agent.id
            version = 1
          }
        }]
      }
    }
  }
}
```